**I run a platform on Stripe Connect, and honestly my payouts never look like a normal shop's. What is Claude supposed to do with that during month-end prep in Anthropic's Small Business plugin?**

It is supposed to ask you. The settlements reference in the plugin's month-end-prep skill carries a warning about Stripe Connect and platform accounts: if the user runs a platform on Stripe Connect, individual transfer payouts may look unusual. The reference tells Claude to ask the user to confirm their Stripe account type if payout patterns don't match expectations. The question depends on that condition, so it comes up when the payouts look different from what was expected.